Having a client ID is only part of being ready to bill customers for Claude usage. The app also needs client authentication, plus an operator service account and a default workspace, and its developer has to have settled the question of getting refresh tokens. Once all of that is in place, the OAuth app in the Claude Console is fully set up for Linked billing, a beta feature on the Claude API.